An editor at a news site writes a few lines telling Claude how to format headlines in her desk's Slack channel. The company already has broader guidance in place for Claude, and she asks whether her lines will replace it.

They will be added to it. For a Slack channel set up for Claude Tag, `settings.instructions` add up across settings levels, meaning the channel and the levels above it. The text of every level that sets instructions is joined, broadest first, so her channel's text follows the text from broader levels.

An engineer can show her the combined text with the `anthropic_beta_claude_tag_slack_channel` data source in the Anthropic Terraform provider (public beta) by setting `include_inherited = true`. Then `settings.instructions` holds what applies in the channel, and `sources.instructions` lists each contributing level in the order their text is joined.